**Fresh plugins on a version-pinned runner**

An operator may want Claude Code itself held at one version on self-hosted runners while plugins keep current. By default that doesn't happen, since plugin marketplaces are not auto-updated on these runners. One environment variable on the runner turns plugin auto-updates on and leaves the binary's pin alone: set `FORCE_AUTOUPDATE_PLUGINS` to `1`. It goes in the runner's environment in self-hosted environments, a public beta for Team and Enterprise plans.

```
FORCE_AUTOUPDATE_PLUGINS=1
```